Microsoft Entra admin consent has to be in place before members with work or school accounts can connect Claude's Microsoft 365 connector. A member who tries earlier sees an error saying that an administrator must grant app permissions before the integration can be used. The connection keeps failing until a Microsoft Entra Global Administrator approves the necessary permissions, which is a one-time consent for the tenant.